**Q: Since `/commit` writes the message for me, I can skip reading it, right?**

Not according to the README for Anthropic's Commit Commands Plugin for Claude Code. Its best practices for `/commit` put it this way: "Trust the automated message, but verify it's accurate". The advice is to let the command analyze your changes and match the repository's commit style, then check that the message it produced describes what you actually changed. The README also recommends reviewing the staged changes, meaning the files set to go into the commit, before committing. It presents `/commit` as the command for routine commits during development, and it expects a person to look over both the contents and the message.